Developers who need remote Code sessions over SSH, the iOS Simulator, or the Auto and Fast modes in Code keep those options when their organization sends Claude Desktop inference through a provider it configures. Extending the app also remains possible, through plugin marketplaces, skills, plugins, hooks, local or remote Model Context Protocol (MCP), and connectors for GitHub and Microsoft 365. All of these are features of Claude Desktop on third-party (3P).